**Who can create a user profile: people and service accounts**

Suppose a backend job has to call `POST /v1/user_profiles` on the Claude API to register each new end customer. If that job authenticates as a service account, a workspace-level grant is enough: being developer or admin in either the workspace or the organization works. A person's credential is judged on organization membership, where that person must be a developer, admin, owner, or primary owner. These role requirements cover credentials that create or manage Claude Platform user profiles, the per-customer records identified by `uprof_` IDs.